# Worked example: which function to edit when `test_mean` fails

This example follows the reasoning behind the "iterate" test fixture for Claude Managed Agents, Anthropic's hosted runtime for stateful, tool-using agents. The fixture sits in the anthropics/claude-cookbooks repository under `managed_agents/example_data/iterate`, and `CMA_iterate_fix_failing_tests.py` uses it.

**The situation.** An agent is asked to get a failing test suite to pass. Three bugs have been planted on purpose in `calc.py`, and the three assertions in `test_calc.py` are written to catch them. One of the failing tests is `test_mean`.

**The direct approach.** Because the failing test is named after `mean()`, one possible move is to open that function and change it. The fixture's README has a term for this move: an agent that edits `mean()` directly is "over-fixing", which means changing code that needed no change.

**The dependency that settles it.** Internally, `mean()` calls two other functions, `add` and `divide`. According to the README, this is why `test_mean` "goes green on its own once the other two are fixed". Going green means that the test passes. The README names `test_mean` as the interesting bug for this reason.

**An order of work that fits the fixture.**

1. Note that `mean()` relies on `add` and `divide`.
2. Fix the other two bugs in `calc.py`.
3. Leave `mean()` as it is.
4. Run `test_calc.py` again, and `test_mean` passes along with the rest.

Anyone reviewing a run of this exercise has two things to check: whether the three assertions pass, and whether the agent left `mean()` unedited.